In one measurement, 650 characters of new prompt text did what the developer predicted, and the Claude app ended up costing the same. The saving from the changed behavior was offset by the tokens the directive added to each request. A cost-saving edit is only a win if the saving exceeds what the added text costs to send every time. The accounting rule is to charge a prompt edit its own token mass, priced at the real cache-adjusted rate.